Before instrumenting anything, the architect of a parcel-locker network sketches how a finished trace should look when her Java service asks Claude to word a pickup reminder. She is unsure which piece of work ends up as the parent of which.

When Claude API spans are connected to an application's own OpenTelemetry traces, three layers nest. The application's span is outermost. It contains the span from the Anthropic Java SDK, which in turn contains the API span.

The nesting comes from where the call is made: inside the application's span, while that span is current.

```java
Span span = tracer.spanBuilder("pickup_reminder").startSpan();
try (Scope scope = span.makeCurrent()) {
    var message = client.messages().create(params, RequestOptions.builder().build());
} finally {
    span.end();
}
```

Reading her trace from the top, she expects `pickup_reminder`, then the SDK span, then the API span.